**Moving a .NET service to a newer Claude API version**

*We've run the Anthropic C# SDK in production for a while and take every patch and minor release. I figured that kept us on the latest Claude API version too. Is there another step?*

There is: upgrade the `Anthropic` NuGet package to a new major version. The API version is an identifier such as `2026-10-21` that every Claude API request uses. In the C# SDK it is tied to the major version, since requests use whichever API version was current when that major version was released. Patch and minor updates keep the same major number, so they leave you on the same API version. To adopt `2026-10-21`, for instance, note that SDK version 13.0.0 is the first release that uses it.